A developer moving Messages API code to Claude Sonnet 5.6 has no dated snapshot name to look up and no choice to make between an alias and a full ID, because the model has one fixed identifier. Five platforms share it: the Claude API, Claude Platform on AWS, Claude Models on Google Cloud (Anthropic managed), Claude Models on Google Cloud (Google managed), and Microsoft Foundry. On each of these, an older value such as `claude-sonnet-4-20250514` is replaced with `claude-sonnet-5-6`.